Seeing `401` in a Claude Enterprise MCP tunnel's proxy log is expected when it comes before sign-in. The result that confirms a working tunnel is `200` or `202`, logged at the time of the test tool call. A different code, or a missing entry for the call, sends you to trace where the request failed. These codes appear in the `status` field of `request completed` lines, and `request_host` carries the connector's hostname, so use it to identify the right line.